TextToQuant, a plugin in the Claude marketplace for backtesting trading strategies written in plain English, can also stress test a strategy. Its listing names four ways of doing so from Claude: parameter sweeps, walk-forward tests, multi-asset checks and an overfitting verdict. The overfitting verdict uses two measures, Deflated Sharpe and PBO.